How expensive could automated reviews get on the busiest day of the year? A developer at a tax-season scheduling tool needs a worst-case figure for a budget spreadsheet, and she can't find any cost number on her own screen.

For risk detection in self-hosted Claude Managed Agents, the feature that checks agent sessions and flags risky ones, spend is limited to $2,000 USD a day at list prices. That limit gives her the daily ceiling for the spreadsheet.

The missing number is a matter of role. Only the `admin` role can see what a check cost. She has the `developer` role, which, like `user`, can run a check but can't view its cost. To add actual figures beside the ceiling, she asks an administrator to look up what recent checks cost.